**Variables that affect Claude Code's configuration directory**

Users who care where Claude Code keeps its configuration saw two relevant updates in June 2025. The later one, version 1.0.28 on June 24, 2025, brought configuration directory support for `XDG_CONFIG_HOME`. The earlier one, version 1.0.6 on June 2, 2025, made Claude Code honor its own variable everywhere, and that variable is `CLAUDE_CONFIG_DIR`.